**Hi! First time writing a prompt that has Claude screen a whole pile of messages. What goes first, what goes last?**

Follow the order in Anthropic's batch content moderation example for the Claude API, which has five parts:

1. The instruction: "Determine the messages to moderate, based on the unsafe categories outlined below."
2. The messages to assess, inside `<messages>` tags, each wrapped with its own ID.
3. The unsafe categories, meaning the kinds of content you want flagged, one per line inside `<categories>` tags.
4. The required JSON format, an object with a `"violations"` array.
5. A closing list headed "Important Notes".

All five parts form one string, sent as a single user message.